**Python tool runner: how do I abort when a tool fails, before Claude receives the error?**

Fetch the tool results yourself inside the loop. In the Anthropic Python SDK's beta tool runner, `runner.generate_tool_call_response()` returns a dict shaped like `{"role": "user", "content": [...]}`. Call it when `message.stop_reason` is `"tool_use"` and test each block for `is_error`. Raising stops the loop; logging and carrying on leaves the error for Claude to handle. Here `my_tool` is your own tool.

```python
import json
import anthropic

client = anthropic.Anthropic()
runner = client.beta.messages.tool_runner(
    model="claude-opus-5-6",
    max_tokens=1024,
    tools=[my_tool],
    messages=[{"role": "user", "content": "Run my_tool with the query 'hello'."}],
)

for message in runner:
    tool_response = None
    if message.stop_reason == "tool_use":
        tool_response = runner.generate_tool_call_response()
    if tool_response is not None:
        for block in tool_response["content"]:
            if block.get("is_error"):
                raise RuntimeError(f"Tool failed: {json.dumps(block['content'])}")
```